**Q: We've shipped plenty of Lambda functions, so I figure moving our Zoom Rivet app to `AwsLambdaReceiver` is safe and User OAuth will carry over as is. Anything I'm missing?**

That assumption about User OAuth is one of the two risks that the rivet-sdk skill in the partner-built Zoom plugin (anthropics/knowledge-work-plugins) lists for its AWS Lambda event receiver scenario. The wording is "User OAuth expectations with unsupported receiver flow", so User OAuth should not be taken for granted with this receiver.

The second risk is a secret token mismatch across Lambda environments. When the same Rivet app is deployed in more than one Lambda environment, the secret token in each one is worth verifying.